Two errors show up while an aquarium tests its visitor Q&A kiosk. The staging project returns 403 on every call. The production project answers normally until someone changes the model, and then it returns a 404 `not_found_error`.

Both projects use Claude Models on Google Cloud (Anthropic managed), the Claude API that Anthropic operates behind Google Cloud access control. The errors have different causes.

The 403 can come from Google, so two checks go first:

- `claude.googleapis.com` is enabled on the project.
- The caller has `roles/claude.user` or `roles/claude.admin`. Organization-level routes, whose paths start with `/v1/organizations/`, need `roles/claude.admin`.

If both pass, the Claude API's general guidance for 403 Forbidden is the next place to look.

The 404 `not_found_error` for a model means that the organization doesn't have access to that model. The fix is to request another one.